**Will a pre-pause checkpoint still link to new ones?**

It will. A checkpoint saved before your organization stopped using Access Transparency can be connected by a consistency proof to checkpoints published after the feature is re-enabled, because the original log resumes. In between, no entries are removed, and you can read and verify them at the endpoints you used earlier. This continuity is a property of the transparency log, the beta append-only record that Anthropic maintains for Access Transparency events.